An urban-planning consultancy runs its traffic-study agent on Claude Fable 5. A developer there assumes only another Fable or Mythos model may guide it mid-task, and has hard-coded a check that rejects Opus.

That check is too strict for the Claude API's advisor tool (beta, header `advisor-tool-2026-03-01`), in which an executor model consults an advisor model during generation. Claude Fable 5, Mythos 5, Opus 5.5 and Opus 5 as executors take the same nine advisors as Claude Opus 5.6: Mythos 5.2, Fable 5.2, Mythos 5.1, Fable 5.1, Mythos 5, Fable 5, Opus 5.6, Opus 5.5 and Opus 5. Opus 5, 5.5 or 5.6 can therefore advise a Fable 5 or Mythos 5 executor. Invalid pairs return a `400 invalid_request_error`.

A valid Messages API pairing:

```json
{
  "model": "claude-fable-5",
  "tools": [
    {"type": "advisor_20260301", "name": "advisor", "model": "claude-opus-5-5"}
  ]
}
```